To keep Claude's last reply in view while drafting a prompt outside the terminal, Claude Code can place that reply at the top of the external editor buffer. Pressing `Ctrl+G` sends the prompt being typed to your external editor, and by default nothing but the prompt is there. The previous response is added, as lines starting with `#`, once the Boolean global config key `externalEditorContext` is changed from its default of `false` to `true` in `~/.claude.json`.